**Q: I've always done `npm install -g` for CLI tools. That's still the advised way to get Claude Code, isn't it?**

No. Claude Code does have an npm package, `@anthropic-ai/claude-code`, and the README of anthropics/claude-code still shows the command:

```bash
npm install -g @anthropic-ai/claude-code
```

That method is labelled "NPM (Deprecated)", however, and a note in the README says: "Installation via npm is deprecated. Use one of the recommended methods below." The methods marked recommended are `curl -fsSL https://claude.ai/install.sh | bash` on macOS and Linux, and `irm https://claude.ai/install.ps1 | iex` in PowerShell on Windows. As for Node.js, a badge at the top of the README lists Node.js 18+.